**Closing an RTMS socket that stops answering pings**

When pongs stop arriving for longer than `config.keepalive_timeout_ms`, the bot in the Zoom plugin's Real-Time Media Streams (RTMS) example (anthropics/knowledge-work-plugins) stops its ping timer and its checking timer, then calls `ws.close(1000, 'Keep-alive timeout')`. The same two intervals are also cancelled whenever the socket closes:

```javascript
ws.on('close', () => {
    clearInterval(keepAliveInterval);
    clearInterval(timeoutCheck);
});
```

The gap since the most recent pong is measured once every 1000 ms by the interval named `timeoutCheck`.